For deployments running async tools, `session_creation_rejected_error` is the failure recorded when a run's session can't use those tools. The scheduled deployment in Claude Managed Agents (beta) is not paused by this error, so its cron schedule keeps triggering. When runs keep failing like this, update the deployment to switch async tools off. With the Python SDK:

```python
client.beta.deployments.update(
    deployment.id,
    async_tools={"type": "disabled"},
)
```